**I'm tearing down the re:Invent 2025 long-horizon coding agent demo and the stack just won't delete. Could leftover storage or container images be involved?**

They could. In Anthropic's archived riv2025-long-horizon-coding-agent-demo repository, the infrastructure README warns that some resources might be retained, naming EFS (the persistent file system) and ECR (the container image repository). Remove those by hand first, then run the destroy command again:

```bash
# EFS
aws efs delete-file-system --file-system-id fs-XXXXX

# ECR (delete all images first)
aws ecr delete-repository \
  --repository-name claude-code-dev \
  --force

# Then retry
cdk destroy
```

Replace `fs-XXXXX` with your file system's ID, which the stack reports after deployment as the `EfsFileSystemId` output. The README also says to delete all images before removing the ECR repository.